With a deadline tomorrow, a legal assistant wonders whether the chart Claude just produced can go straight to the other side's lawyers, saving the attorney a late night.

It cannot. The `/claim-chart` skill in Anthropic's claude-for-legal `litigation-legal` plugin states that it does not serve, file, or sign anything. Every output is a draft, and an attorney serves and files. The skill has Claude write markdown, CSV, and Excel or Sheets output for the `claim-charts/` folder, with a work-product header on each. The spreadsheet's notice includes the sentence: "Nothing in this chart has been filed or served; it is a draft for attorney review."

If the user's configured role is Non-lawyer, the skill adds a warning that an attorney in the relevant jurisdiction must review the chart before it is used for any legal purpose, along with a one-page brief to bring to that attorney.